An operations lead supports advisors who serve whole families as well as single account holders. He needs to know whether a Claude add-on can set up, copy, and look up portfolios, and whether it has anything for households or ready-made allocations.

The BlackRock Advisor Center connector for Claude includes tools named for each of those. A tool is an individual function the connector exposes, and its marketplace listing shows these nine portfolio and model tools by name only:

```
create_portfolio
clone_portfolio
get_portfolio
list_portfolios
create_household_portfolio
clone_household_portfolio
list_household_portfolios
get_model
list_models
```

The household names cover create, clone, and list. The listing also says advisors can browse model portfolios and construct proposed allocations, with prompts such as "Compare this client portfolio against this model portfolio." The connector does not recommend or place trades.